A dental-supply distributor wires its systems together in a visual workflow builder whose only way to reach an outside service is a generic "HTTP request" block. The person configuring it must fill in the headers for an order-triage agent by hand.

Claude Managed Agents (beta) can be called this way, provided each request carries three items: an API key, an API version and a beta opt-in.

```
Authorization: Bearer <key>
anthropic-version: 2026-10-21
anthropic-beta: managed-agents-2026-04-01
```

The key may go in an `x-api-key` header instead of `Authorization`. The date `2026-10-21` is one example of an `anthropic-version` value. The `anthropic-beta` header is the extra that Managed Agents endpoints require beyond the key and version. The value shown covers agents, environments, sessions, vaults, deployments and deployment runs; memory store requests send only `agent-memory-2026-07-22`, and sending both there returns a 400.